A grant-writing tool for nonprofits has one main agent that drafts proposals and a couple of helpers that check figures and citations on other models. The developer wants to push a funder's new word limit into the session and worries that one helper's model will cause the request to fail.

The helpers' models play no part. In Claude Managed Agents (beta), a `system.message` event, which appends system-level context mid-session, lands on the primary thread only. Because of that, the API does not check subagent models for support. It looks only at the agent's primary model: if that model lacks support for mid-conversation system injection, the event is rejected with the validation error `model_does_not_support_mid_conversation_system`.

The same rule affects the design. The event carrying the word limit is delivered to the primary thread, not to the subagents' threads.